An operations engineer at a ticketing startup is preparing the host that will run the team's own seat-lookup function for an agent. He needs to know which values to set on the machine and where each one goes in the Python program.

The program is `EnvironmentWorker`, the Python SDK's worker for self-hosted sandboxes in Claude Managed Agents (beta). Anthropic's sample for serving custom tools reads two variables: `ANTHROPIC_ENVIRONMENT_KEY` for the environment key and `ANTHROPIC_ENVIRONMENT_ID` for the environment ID. The key is used twice, as the client's `auth_token` and as the worker's `environment_key`. Inside an async function, with `lookup_seat` as his custom tool:

```python
environment_key = os.environ["ANTHROPIC_ENVIRONMENT_KEY"]
environment_id = os.environ["ANTHROPIC_ENVIRONMENT_ID"]
async with AsyncAnthropic(auth_token=environment_key) as client:
    await EnvironmentWorker(
        client,
        environment_id=environment_id,
        environment_key=environment_key,
        workdir="/workspace",
        tools=lambda env: [*beta_agent_toolset_20260401(env), lookup_seat],
    ).run()
```

The host needs no Claude API key to post custom tool results, because the environment key authorizes that.